`"defaultShell": "powershell"` tells Claude Code to run your `!`-prefixed shell commands in PowerShell, and it works only while the PowerShell tool is on. Enable that tool by setting `CLAUDE_CODE_USE_POWERSHELL_TOOL=1`. Claude Code swaps in the other shell when the one you named is unavailable: `"powershell"` falls back to Bash if the PowerShell tool is off, and `"bash"` falls back to PowerShell if Bash isn't installed.

```json
{
  "defaultShell": "powershell"
}
```